**Running tasks inside webpages**

When an agent has work to do within a webpage, Claude Opus 5.6 has a tool suited to the job. Developers coming from Claude Opus 4.1, 4.5, 4.6 or 4.7 gain this capability as part of the migration to `claude-opus-5-6`. On Claude Platform it is called the browser use tool.